**Testing rules without keeping the output**

Refining the rules, not making incremental progress, is the aim of the trial stage in Anthropic's July 2026 guide to migrations with Claude Code, so any files translated during it get discarded. How the trial runs depends on the project. A redesign has its design document attacked by adversarial reviewers and then validated through a disposable end-to-end run. A port that keeps the old structure can instead diff two translations of one file, a method limited to that case because it needs line-by-line comparison. Both variants belong to step 2, stress-testing the rules.